An engineer at a bank is writing an importer that loads Anthropic's misuse reports about a Claude-based helpdesk bot into an investigation tool. Investigators mostly ask who sent a flagged message, so he needs to know the format of the data and where the sender appears.

The reports are Safety Cases from Enterprise Frontier Safeguards (beta), and how they are read depends on the channel. In the bank's own bucket, each Safety Case is a JSON file that the importer can parse.

Through the Safety Cases API, which is in beta and offered on select platforms, reading takes two stages. The importer first lists the Safety Cases and then reads each message. For each message, the API returns the sender if Anthropic recorded one. His importer therefore has to handle messages with no sender, and the bank's own logs are part of the investigation too.